**What to request from your cloud administrator**

Ask for a private, otherwise empty bucket on which no rule locks, archives, or deletes objects, created on AWS in the account of the server's identity. Ask also for a grant to the server's workload identity. That means Storage Blob Data Contributor on Azure Blob Storage, Storage Object User on Google Cloud Storage, or, on Amazon S3, permission to list, get, put, and delete objects and to abort multipart uploads. A bucket prepared this way can serve as the file store for the Files API (preview) when self-hosted Claude Managed Agents runs on Kubernetes.